Murali Vu began connecting his startup's second Slack workspace to Claude, got pulled into a meeting, and never returned to it. Days later he adds instructions on a channel page and sees: "These settings aren't applied while Claude Tag setup is incomplete for this workspace or channel."

Claude Tag, the feature that runs Claude in Slack, is waiting for him to finish that workspace's setup. Beside the notice is a button reading **Resume** *workspace* **setup**, with the workspace's name in the middle. Because Murali is on a channel's page, the label names the workspace the channel belongs to, which tells him which setup was left unfinished.

He selects the button and completes the remaining setup. The instructions he entered were saved all along.